An agent that tidies files for a dry-cleaning chain shares a machine with a cron job that deletes hidden files, and the agent's fabric-care notes have stopped reaching other branches. The notes live in a memory store, used by a Claude Managed Agents session in a self-hosted environment. Each store directory under `/mnt/memory/` contains a marker file, `.anthropic-memory-store`, and the SDK worker `EnvironmentWorker` will not sync a directory whose marker is missing or altered. The cron job must leave that file alone. With the marker intact, the worker reconciles in both directions: remote changes are written to disk, and files the agent changed are uploaded to Anthropic. It does so after tool calls and at most once per sync interval. The interval defaults to 15 s, has a 5 s minimum, and is set in Python with `memory_sync_interval`.